**"Am I free Friday afternoon?" when only a weather tool is declared (Python)**

A user asks about their schedule, but the request declares only `get_weather`. In the Python SDK, that tool stays in `tools`, the calendar server's connection goes in `mcp_servers`, and a system message offering its `mcp_toolset` follows the question. Since mid-conversation MCP addition is in beta on the Claude Messages API, the request carries two `betas` values and goes through `client.beta.messages.create`.

```python
client = anthropic.Anthropic()

get_weather = {
    "name": "get_weather",
    "description": "Get the current weather for a location.",
    "input_schema": {
        "type": "object",
        "properties": {"location": {"type": "string", "description": "City name"}},
        "required": ["location"],
    },
}
add_calendar = {
    "role": "system",
    "content": [{
        "type": "tool_addition",
        "tool": {
            "type": "tool_definition",
            "definition": {"type": "mcp_toolset", "mcp_server_name": "calendar"},
        },
    }],
}

response = client.beta.messages.create(
    model="claude-opus-5-6",
    max_tokens=1024,
    betas=["inline-tools-2026-09-15", "mcp-client-2026-09-15"],
    mcp_servers=[{"type": "url", "url": "https://mcp.example.com/calendar",
                  "name": "calendar", "authorization_token": "YOUR_TOKEN"}],
    tools=[get_weather],
    messages=[
        {"role": "user", "content": "Am I free Friday afternoon?"},
        add_calendar,
    ],
)
```